The `incomplete` flag, when it is `true` on a `content_block_stop` event, means that the block just closed is not part of the final Message `content`. A Claude Messages API stream can include it if the request enables Resumable Messages, a feature in beta. Two rules follow for code handling such a block: do not parse its tool input, and do not wait for its thinking signature.